**`apierr.StatusCode` stands in for per-status classes in Go**

`apierr.StatusCode` holds the HTTP status of a Claude API error response in the Go SDK, where `apierr` is a `*anthropic.Error` that `errors.As(err, &apierr)` has filled. The SDK has that single error type and no class per status, so a comparison selects the status. When `err` isn't `nil` and `errors.As` doesn't match, the cause is a connection failure, a client timeout or a connection that dropped in mid-stream.

```go
var apierr *anthropic.Error
if errors.As(err, &apierr) && apierr.StatusCode == http.StatusTooManyRequests {
    // 429
}
```